Central monitoring, as the clinical-trial-protocol skill in Anthropic's `anthropics/life-sciences` repository describes it, is remote review of trial data. Data in the electronic case report form (eCRF) is reviewed in real time for quality, consistency and patterns. Statistical methods are applied to detect outliers, unusual patterns and potential fraud. The approach is risk-based, so its focus is on key data points.